# Troubleshooting the legacy Claude Enterprise usage report

These entries cover `GET /v1/organizations/analytics/usage_report` in the Claude API, which needs a Claude Enterprise plan and a key with the `read:analytics` scope. The report is legacy; `GET /v1/organizations/analytics/usage` is the endpoint for new integrations.

**`model`, `product` and similar fields are all null.**
These are dimension fields, meaning labels that describe how a row was grouped. The full set is `claude_tag_category`, `claude_tag_user_id`, `context_window`, `inference_geo`, `model`, `product`, `rbac_group_id`, `slack_channel_id` and `speed`. A dimension is filled only when the request lists it in `group_by[]`. Adding `group_by[]=model` yields values such as `claude-opus-5-5`, although rows not attributed to a specific model, such as code execution, can remain null.

**`claude_tag_user_id` matches no claude.ai account.**
The field holds a Slack user ID, such as `U0123ABCDEF`, because Claude Tag is the Claude product in Slack. Other identifiers have their own shapes: `C0123ABCDEF` for `slack_channel_id`, `rbac_group_012rppKaSVsmTo6NqRDXQXNF` for `rbac_group_id` and `org_013FP9SaFPBg7Kw7fetjn6cF` for `organization_id`. Grouping by `claude_tag_user_id` cannot be combined with `group_by[]=rbac_group_id` or the `rbac_group_ids[]` filter.

**The latest buckets of the range are missing.**
Check `has_more`. If it is `true`, repeat the request with the `next_page` value as the `page` parameter, and leave every other parameter as it was.

**A later page returns HTTP 410.**
The cursor, which is the opaque `next_page` value, has expired; this can happen after the underlying data refreshes. Restart pagination from the first page.